A developer who has just joined a health-data team opens the fraud-detection skill in Anthropic's anthropics/healthcare GitHub repository and wonders how Medicaid policy sources get collected for each state, and how the work is tracked. The answer is in `state-policy/STATES.md`, part of the skill in the healthcare plugin, titled "State Medicaid policy scrape — checklist". It has one row per state, and each row begins with a checkbox.

The file describes a loop that works through the rows in order:

1. Pick the first row marked `[ ]`.
2. Discover the state's policy index URL.
3. Scrape the policy-PDF links in Chrome.
4. Write `<state>.json`, the fetch-reference source entry for that state.
5. Flip the row to `[x]`.

An `[x]` therefore marks a state that the loop has finished, and the first `[ ]` shows where it would continue.